A theoretical computer scientist, back from a day of teaching, wants an accurate picture of her long proof attempt, including what failed. The running summary kept by the math-proof plugin's siege skill is meant to give that picture. The plan brief tells the judge, the sub-agent that plans each round, to record four things in it:

- what has been established, citing the result file that showed it, for example `round2_q3`;
- promising partial progress;
- dead ends, and why each is dead;
- the open gaps that stand between the current state and the goal.

Later rounds depend on this text to know what came before, so the brief adds a warning: "Be honest — an overclaimed summary poisons every later round." The citations let her go from any established claim to the worker's file behind it.